A technical co-founder has two questions on the same morning. Users reported failed blockchain requests overnight, and her finance colleague wants to know how much the service is being used and what it costs.

Five tools in the QuickNode connector for Claude serve monitoring and billing. For the failures, `list-endpoint-logs` lists an endpoint's logs, `get-endpoint-log-details` opens the details of a log, and `get-endpoint-metrics` retrieves the endpoint's metrics. For her colleague's question, `get-rpc-usage` covers RPC usage and `get-billing` covers billing information.

These tools correspond to two capabilities that QuickNode names in its Claude marketplace listing: monitoring logs and usage, and handling billing visibility. The listing says both are available from natural language, so the co-founder can put both questions to Claude through the same connector.